A job board written in Ruby converts free-form postings into records with title, salary and location. On Claude Opus 4.5 it got JSON in a fixed shape by setting `output_format`. The maintainer is upgrading to Claude Fable 5.2 and needs to know where that setting goes.

For code leaving Claude Opus 4.5 or earlier, `output_format` is replaced by `output_config.format`, the setting for JSON outputs. The name varies by SDK:

* Ruby: `output_config.format_`
* Java and PHP: `outputConfig.format`
* C# and Go: `OutputConfig.Format`

The job board therefore uses `output_config.format_`, with the trailing underscore, in requests to `claude-fable-5-2`.

One exception applies. In an organization that uses customer-managed encryption keys, Claude Fable 5.2 doesn't support structured outputs. Such an organization sends neither the old field nor the new one, and validates the JSON in its own code.